The Messages API on Claude Platform accepts `search_result` blocks in two places, directly in a user message and inside a `tool_result`, and one conversation may use both. With citations enabled, a supported model such as `claude-opus-5-6` cites from either place, and one answer can cite both. Citations must be enabled on all search results in the request or on none. A `tool_result` holding any `search_result` must hold only `search_result` blocks. Managed Agents differs: it accepts search results only in tool results, and its `agent.message` events don't include citations.